**What adding Claude to a Slack channel usually triggers**

When a teammate adds Claude to a Slack channel, that is usually the moment of Claude's first use there, and first use makes Claude Tag hold a settings record for the channel. Someone working in claude.ai can produce such a record too. Neither path involves a call from your code, yet the channel then has an ID and shows up in the lists of the Claude Tag API (beta, Claude Enterprise organizations only). A channel in this state is called set up.